**What should I put in the ticket to our PKI team? We chose "Your own server certificate" for the MCP tunnel in Claude Enterprise.**

Ask for two items from your certificate system.

The first is a self-signed root certificate authority (CA) that meets all of the tunnel's CA certificate requirements, with its certificate saved as `ca.crt`. It must be dedicated to the tunnel, because anyone who holds a connect token can impersonate your proxy if they can get a certificate for your tunnel domain from that CA.

The second is the proxy's server certificate and key, `tls.crt` and `tls.key`, issued directly from that root CA and meeting all of the server certificate requirements.

If a CA created for this option is already active on the tunnel, drop the first item and issue from that one.